A strategy lead at a bank is tired of briefings that only list transactions. She wants to know whether money is moving toward younger companies, which corners of fintech are busiest, and whether prices are rising.

Step 5 of the funding-digest skill in S&P Global's plugin has Claude look for such patterns before it designs the slide, so that the data surfaces a story. The trends it identifies are:

- total capital deployed in the period versus what is typical, if historical data is available;
- the hottest sub-sectors, measured by most rounds and most capital;
- round stage distribution, showing whether early-stage or late-stage deals dominate;
- the most active investors across the digest;
- geographic concentration;
- whether pre-money valuations are compressing or expanding.

The first comparison is conditional on having historical data, so her digest may not always include it.